**What the plugin configuration dialog is built from**

In the dialog where Claude Code asks a user for a plugin setting, the label comes from `title` and the help text under the field comes from `description`. The kind of value expected, whether `string`, `number`, `boolean`, `directory` or `file`, comes from `type`. None of the three can be left out of an entry under `userConfig` in `plugin.json`. A misspelled or made-up key isn't tolerated either, because these entries are strict objects and validation rejects keys it doesn't know.